The teleprompter at a community radio station should scroll only the words of the script that Claude is writing. Its Java developer converts each incoming piece to a string and cuts the words out with a regular expression, which breaks on quotation marks.

No string parsing is needed in the Anthropic Java SDK, because typed accessors lead from a `RawMessageStreamEvent` (one chunk of a message stream) to the generated text in three hops. `event.contentBlockDelta()` gives the content block delta event. `deltaEvent.delta().text()` gives the text delta inside it. `textDelta.text()` gives the text to print.

```java
try (StreamResponse<RawMessageStreamEvent> streamResponse =
         client.messages().createStreaming(params)) {
    streamResponse.stream()
        .flatMap(event -> event.contentBlockDelta().stream())
        .flatMap(deltaEvent -> deltaEvent.delta().text().stream())
        .forEach(textDelta -> IO.print(textDelta.text()));
}
```

The first two hops are chained with `flatMap`, and the third happens in `forEach`.